**I'm new to open source and a bit nervous. If I sign the contributor agreement for the Anthropic Terraform project, does that stop me from reusing my own code in my other projects?**

No. The Anthropic Terraform project's Individual Contributor License Agreement (CLA) v2.2 addresses this in its opening paragraph: "It does not change your rights to use your own Contributions for any other purpose." Code you contribute to the project stays available to you for other uses. The same paragraph describes the agreement as being for your protection as a contributor, as well as for the protection of Anthropic, PBC and its users.